An administrator who needs a check that sees a Claude Code tool call both before and after mods change it gets that from hooks in managed settings. The check fires first, and a block at that stage means the `tool.call` hooks of mods (plugins that execute code inside Claude Code) are never invoked for the call. Should a mod rewrite a call that passed, the check fires again on the new form and can, by default, still stop it. The hook type that behaves this way is a managed `PreToolUse` hook.